The Instructions field in Claude for PowerPoint holds preferences that apply to every conversation in PowerPoint. It is found by opening Settings in the add-in sidebar. Typical contents are brand guidelines such as "always use one-line bullets," a preferred slide structure, or recurring context about the user's workflow. Instructions set in PowerPoint apply only to PowerPoint, and they are separate from any Instructions set in Excel or Word.